A developer at a law firm is building an eDiscovery export tool. She has the ID of a Cowork session that ran in the cloud and needs the conversation itself. The Compliance API, whose session endpoints are available only to Claude Enterprise organizations, has a messages endpoint for remote sessions: `GET https://api.anthropic.com/v1/compliance/apps/sessions/remote/{session_id}/messages`. It returns the session's transcript, made up of user prompts, assistant responses, and tool calls and results. She sends a Compliance Access Key with the `read:compliance_user_data` scope in the `x-api-key` header, plus the version header `anthropic-version: 2026-10-21`:

```bash
curl --fail-with-body -sS \
  "https://api.anthropic.com/v1/compliance/apps/sessions/remote/cse_01WpQrStUvXyZaBcDeFgHjK6/messages" \
  -H "x-api-key: $ANTHROPIC_COMPLIANCE_ACCESS_KEY" \
  -H "anthropic-version: 2026-10-21"
```

An Admin API key (`sk-ant-admin01-...`) would not work, because calls authenticated with one return 403 Forbidden.